Kenji, a freelance translator, took a paid Claude plan for one large project. The job is done, so he deleted the app from his Android phone and assumed that this ended the plan too.

It didn't. Uninstalling Claude for Android removes the app from the device, but an active paid subscription is not automatically canceled along with it. Deleting the app and ending the plan are two different actions.

To stop a Pro, Max, or Ultra subscription, Kenji needs to cancel it himself by following the Claude Help Center instructions "Cancel your Pro, Max, or Ultra subscription on Claude for Android," found here:

```
https://support.claude.com/en/articles/8325617-cancel-your-pro-or-max-subscription#h_916bc20742
```

Any paying subscriber who removes the app through "App Info" and "Uninstall" faces the same separate step.